Marco is a TypeScript developer building an internal dashboard of his company's claude.ai conversations. He wants to define a type for the reply before he writes the parsing code, and he wonders whether he has to sort the rows himself.

The Compliance API's List chats endpoint, `GET /v1/compliance/apps/chats`, returns an object with four top-level fields:

- `data`: an array of chat metadata objects
- `has_more`: a boolean saying whether more records may exist beyond the current result set
- `first_id`: a pagination cursor, string or null
- `last_id`: a pagination cursor, string or null

His type should allow null for both cursors. For oldest-first order he needs no sorting code: `data` arrives sorted chronologically, time ascending, by the request's `order_by` key, which defaults to `created_at`. Chats that tie on that key are ordered by id.